**Q: I rewrote our truncation, reminder injection and tool loading in one branch, and fewer thinking blocks drop on Claude Mythos 5.2. Done?**

Split the branch. For preserved thinking on the Claude API, where edits to earlier history invalidate later `thinking` blocks, make one change per cause. Before and after each change, compare the break share (the share of conversations that break) and the first-break turn, then keep or revert that change. A combined branch hides which fix worked.

Fewer drops also say nothing about answer quality. Fixes that affect behavior need an eval to confirm quality, with safety fixes as the exception. Where no eval exists yet, mark such a fix as needing one.